**A visible attestation that changes nothing**

Seeing an attestation on a control does not mean it influences the result. In this abridged entry from the Claude Compliance API Security posture endpoint, the end date has come, so the manual control is rated as though nobody had attested:

```json
{
  "status": "not_attested",
  "rating": "not_attested",
  "attestation": {
    "state": "review_due",
    "attested_at": "2026-11-02T09:30:00.008771Z"
  }
}
```

Only kinds that the response ordinarily displays linger this way; omitted kinds stay `null` after lapsing. The sign of an attestation without effect is a `state` that is neither `in_force` nor `null`.